**What geographic settings can I read from a workspace with the Anthropic Terraform provider's beta workspace data source?**

The `anthropic_beta_workspace` data source in the Anthropic Terraform provider (`anthropics/anthropic`, in public beta) exposes a read-only `data_residency` block. It has three attributes: `allowed_inference_geos`, a list of strings naming the permitted inference geos; `default_inference_geo`, a string giving the geo applied when a request omits the parameter; and `workspace_geo`, a string giving the region where workspace data is stored. Because all three are read-only, you look them up by workspace ID and do not set them here.

```hcl
variable "workspace_id" {
  type = string
}

data "anthropic_beta_workspace" "this" {
  workspace_id = var.workspace_id
}

output "residency" {
  value = data.anthropic_beta_workspace.this.data_residency
}
```